**Q: The weather API returns several response shapes. Does the Go MCP example need a separate fetch function for each one?**

A: One generic helper covers them all. The Go weather server in the Model Context Protocol (MCP) tutorial defines it with this signature:

```go
func makeNWSRequest[T any](ctx context.Context, url string) (*T, error)
```

It builds a GET request with `http.NewRequestWithContext`, sets two headers, sends the request with `http.DefaultClient`, and decodes the JSON body into type `T`. The headers are set as follows, where `UserAgent` is the constant `"weather-app/1.0"`:

```go
req.Header.Set("User-Agent", UserAgent)
req.Header.Set("Accept", "application/geo+json")
```

The caller picks the struct for the National Weather Service response it expects, for example the `PointsResponse` struct that holds a forecast URL:

```go
pointsData, err := makeNWSRequest[PointsResponse](ctx, pointsURL)
```